**Code review: adding a Google Cloud client to a Rust service**

This pull request moves a Rust service to Claude Models on Google Cloud (Google managed) with the Anthropic Rust SDK, the `anthropic` crate. It adds this code:

```rust
use anthropic::platforms::vertex;

#[tokio::main]
async fn main() -> anthropic::Result<()> {
    let client = vertex::ClientBuilder::from_env()
        .region("global")
        .project("my-project")
        .build()?;
    Ok(())
}
```

**Comment 1: the dependency change is missing.** The import is right, but the cloud clients are behind Cargo features, which are optional parts of a crate that a project switches on. The command has the form `cargo add anthropic --features <feature>`, so this change needs:

```bash
cargo add anthropic --features vertex
```

**Comment 2: confirm which Google offering we use.** Two features cover Google Cloud. `vertex` is for the Google managed offering, and `google-cloud` (module `google_cloud`) is for Claude Models on Google Cloud (Anthropic managed). The remaining platform features are `bedrock` for Amazon Bedrock, `aws` for Claude Platform on AWS and `foundry` for Microsoft Foundry. The description says Google managed, so `vertex` matches.

**Comment 3: please add tests.** The `test-util` feature provides a mock client, `MockHttpClient`, in `anthropic::transport::mock`. A test queues a reply with `push_message(Message::mock("Hi!"))`, makes a call through the mock's `client()`, and inspects the recorded request with `last_request()`. Enable it with `cargo add anthropic --features test-util`.

**Comment 4: take care with upgrades.** The crate's versions follow SemVer (semantic versioning) by Cargo's definition. The Rust SDK is still in beta, and a minor release before 1.0 is allowed to contain breaking changes. A minor version bump should therefore get its own pull request and a full test run.